**How the Claude API represents a connected Slack workspace**

A Slack workspace can be connected to Claude Tag by the organization itself or by way of the organization's Slack Enterprise Grid. In both cases, fetching it with Get Slack Workspace, the beta endpoint at `GET /v1/organizations/claude_tag/slack_workspaces/{id}`, yields the same type of object. Its settings are the workspace's stored ones by default, or the ones that apply in the workspace with `include_inherited=true`. The Claude API calls this type `BetaClaudeTagSlackWorkspace`.